A client who sold a rental property has asked to talk about taxes at his next review. His advisor, who came to the profession from accounting, wants one tax year's key numbers in a single line of the prep notes.

Anthropic's Claude for Financial Advisors plugin provides this as the tax snapshot, part of the Planning Opportunities section of its pre-meeting template for client review prep. The snapshot names the estate platform it comes from and the tax year it covers. It lists filing status, AGI (adjusted gross income), taxable income, federal tax, state tax, capital gains, dividends and deductions, and it closes with the federal and state brackets as the platform returned them.

The plugin describes itself as educational and operational support for advisors, not investment, legal, or tax advice.